`/login` is the Claude Code command to run when a session for a GitHub Enterprise Server (GHES) repository fails to start with `Unable to get organization UUID`.

```text
/login
```

Sign in with an account that belongs to your Team or Enterprise organization. The choice of account is important, because GHES support is limited to those two plans, and the error indicates that no claude.ai organization could be read from the credentials you had.